`memory_store_id` is the single path parameter of Retrieve a Memory Store, a beta endpoint of the Claude API. It is a string, and it identifies which memory store (a named container for agent memories in Claude Managed Agents) the request should return. Values take the form `memstore_...`. The parameter fills the last segment of the route:

```
GET /v1/memory_stores/{memory_store_id}
```